`/login`, `claude auth login`, and `claude setup-token` are Claude Code commands whose browser sign-in relies on a local port. Claude Code opens that port on `127.0.0.1`, and the browser returns the sign-in result to it. Two messages report that the port couldn't be opened: the notice beginning `The browser can't return the sign-in to Claude Code automatically`, where the sign-in continues without the port, and the error containing `Couldn't start the local listener that receives the browser sign-in`, where the sign-in stopped.